A read point in Claude API prompt caching is a position in the prompt up to which cached content can be reused. In a multi-turn conversation, a `cache_control` breakpoint is placed on the last content block of each newly appended turn. Breakpoints from previous turns do not lose their use when a newer one is set. They stay valid as read points, so cache hits accrue incrementally while the conversation grows.